**A refusal message in a multi-workspace Slack channel**

If Claude Tag posts a refusal rather than an answer in a channel that spans several Slack workspaces, two alternatives work: a DM to Claude, or a channel belonging to a single workspace. Claude refuses in this way when the workspaces sharing the channel are connected to different Claude organizations, the accounts that companies set up for Claude. You can't check those connections from within Slack, and the refusal message itself is what reveals the mismatch.